**When a proxy intercepts Claude Code's fast mode check**

Some proxies intercept the request that Claude Code sends to find out whether fast mode is available, instead of refusing it. For a proxy that behaves this way, the client-side availability check can be skipped altogether. Do so by giving the environment variable `CLAUDE_CODE_SKIP_FAST_MODE_ORG_CHECK` the value `1` before launching Claude Code.

```powershell
$env:CLAUDE_CODE_SKIP_FAST_MODE_ORG_CHECK = "1"
claude
```